`EnterWorktree`, when added to `disabledBuiltinTools` in Claude Desktop's configuration, turns off the remote host's `WorktreeCreate` hook for every SSH host. Without it, Claude Desktop 18.57950.1 or later by default runs that hook on a Linux host when a user starts an SSH remote session with **Worktree** turned on, and the session works in the folder that the hook creates. The same entry also turns off the host's `WorktreeRemove` hook.